Code that groups Claude Code usage by person can't assume every record has an email address. Most do, because OAuth is the most common way users authenticate, and those records hold `email_address`. Records for users who authenticate with an API key hold `api_key_name` instead. In the Claude Code Analytics API, both identifiers live in the `actor` field: the email form is called `user_actor`, and the key-name form is called `api_actor`.